**Q: I've used dropdowns for filters in every web app I've shipped. Any reason not to use them in an MCP App for Claude?**

There are two reasons. Menus conflict with the host container, the part of Claude's interface that holds your MCP App, and they're harder to use on mobile. Dropdowns, context menus, and popover panels can get clipped by container boundaries or create z-index conflicts with the host UI. Prefer controls whose options are visible: segmented buttons, toggle chips, and inline tabs. A status filter with three values, for instance, can be a segmented button that shows all three at once, and filters that users switch on and off individually can be toggle chips.